Mei runs platform engineering at a travel-booking company and keeps hearing that Claude Code makes people faster. She wants evidence in shipped work: does more code reach the repository when the tool is involved?

Contribution metrics, a Claude Code analytics feature in public beta, measure how Claude Code affects engineering velocity. The feature connects to the organization's GitHub account and tracks code shipping activity with and without Claude Code, which shows where the tool makes a difference. Mei checks the conditions before planning around it:

- It is for Team and Enterprise organizations, and Claude Console users can't get it.
- GitHub Cloud is required.
- Organizations with zero data retention (ZDR) enabled for Claude Code are excluded.

Her company is on an Enterprise plan, hosts its code on GitHub Cloud and has not enabled ZDR, so it is eligible.